**`disableAllHooks` for a single `claude -p` run**

`disableAllHooks` turns Claude Code's hooks off. To apply it for one `claude -p` run in a repository you didn't write, pass it through `--settings`:

```bash
claude -p --settings '{"disableAllHooks": true}'
```

Putting the key in your user settings alone isn't enough. The repository's project settings take precedence over user settings, so the repository can set `disableAllHooks` back to `false`.